A provider's driver is the recommended starting point for the beta browser and computer toolsets in Anthropic's Python and TypeScript SDKs. The driver is what operates the browser or desktop, and with a published one an agent takes a few lines of code. If no provider's driver fits, you can write your own using a browser automation library such as Playwright, which is an advanced case.